**Worked example: a `read_page` tool-use block**

In the Claude Messages API, a call to the browser toolset's `read_page` tool, which returns an accessibility tree of a page, is represented by a `BrowserReadPageToolUseBlock`. The block below has an illustrative `id`, and its `caller` field is left out for brevity.

```json
{
  "type": "tool_use",
  "id": "example_1",
  "name": "read_page",
  "toolset_name": "browser",
  "input": {
    "depth": 5,
    "filter": "interactive"
  }
}
```

`type` is `"tool_use"` and `toolset_name` is `"browser"`. The `id` must be a string that matches `^[a-zA-Z0-9_-]+$`, which admits letters, digits, underscores and hyphens. The `caller` field, of type `ToolUseCaller`, records who invoked the call, which is either the model directly or a server tool acting on the model's behalf.

Inside `input`, a `depth` of 5 lowers the maximum tree depth from its default of 15. It could go as low as 1, the minimum. The `filter` value `"interactive"` keeps interactive elements only. Removing that line would return every visible element, and changing it to `"all"`, the other value of `BrowserReadPageFilter`, would add off-viewport elements as well.

`BrowserReadNetworkToolUseBlock`, `BrowserRightClickToolUseBlock` and `BrowserScreenshotToolUseBlock` have the same outer fields. Each has its own `input` type and its own `name`, which is `"read_network"`, `"right_click"` or `"screenshot"` respectively.